**I've been reading about Beckett and my understanding is that Claude can change things in it, not only look them up. So if I wanted something added to my grocery list, Claude could do that. Have I got that right?**

Yes, that matches what Beckett says about itself. The plugin's listing in the Claude marketplace states, "Claude can find and update any of it." The "it" covers everything the listing names: notes, tasks and reminders, the calendar, grocery lists, recipes and meal plans, watchlists, birthdays, and habits. By that description, Claude can both retrieve an entry, such as a saved recipe or a birthday, and modify one, such as a grocery list or a task.